**We run Claude Haiku 5.5 for routing and Claude Fable 5.2 for agent work. Do I need to hunt down separate prompting guides?**

Start with a single one. Anthropic's Prompting best practices guide holds two kinds of advice: general guidance on prompting Claude, and model-specific guidance aimed at particular models. Since it carries both, it's the place to look whether you're tuning prompts across your whole system or for one model in it.

A sensible way to use it in your setup is to read the general material first and apply it to both workloads. After that, check what model-specific advice applies to the models you call and adjust the routing prompts and the agent prompts separately.